`Running` without Ready, on a new pod of a Claude Enterprise MCP tunnel installed with Helm, needs two investigations, not one. Work through why the tunnel client never connects, using its `doctor` diagnostic command in the pod's `tunnel-client` container. Also check whether the tunnel is at capacity, a condition in which `doctor` passes.